The setup wizard of a parking-garage operator shows "Unknown failure" whenever saving a service login fails and no error code arrives. The developer suspects a flaky connection and plans automatic retries.

Resending the same request won't help. In the Claude Tag API (beta, Claude Enterprise organizations only), a request for a Claude Tag Bundle credential returns `400` with no error code when a field is outside its length, entry count or range limit. Examples are a `display_name` over 255 characters, a ninth `path_prefixes` entry, or a `jwt_lifetime_seconds` of 7200, where 1–3,600 is allowed. When the API refuses any field of an add request, it stores nothing.

This differs from a full Bundle, which does name its error, `credential_limit_exceeded`. On a `400` without a code, the wizard should check each field against its limit and have the user correct it.